**What the Claude for Teachers Enterprise offering includes**

The Claude for Teachers Enterprise offering, which Anthropic makes available to US K-12 schools and districts, comes with four named components. They are single sign-on, role-based access control, domain capture, and a K-12 data processing agreement. These arrive as part of the same offering that lets a school or district bring Claude for Teachers to every teacher, and that offering is free for qualifying organizations.